A developer running a real-estate listing assistant tweaks one sentence of its instructions and is surprised that the listings and chat history, both untouched, are no longer read from the cache. This is how prompt caching in the Claude Messages API treats multiple breakpoints, the `"cache_control": {"type": "ephemeral"}` markers that divide a prompt into segments. A change at any breakpoint invalidates that segment and every segment after it. Segments that come earlier stay valid.

The assistant has four segments in order: tool definitions, instructions, listing documents and conversation. Editing the instructions costs it the second, third and fourth, while the tool definitions are still reused. Had the developer changed the listings instead, tools and instructions would have survived. Placing the rarely changing instructions ahead of the frequently updated listings is what lets listings change without disturbing them.